To learn where its protocol sets tighter eligibility rules than comparable studies do, a team can go back to Claude once the clinical trial protocol draft exists. The user asks Claude to set the team's criteria beside those of the similar trials it found earlier, point out where the team's are stricter, and give the NCT number of every trial cited. Claude can draw the full criteria from ClinicalTrials.gov, the site searched by the Clinical Trials connector.